# Worked example: clicking inside a canvas with browser use

A developer asks `claude-opus-5-5`, through the browser use tool (`browser_toolset_20260801`), to select a shape in a web drawing app that renders to a canvas. Canvas interfaces often expose no useful accessibility node, as is also true of embedded video, remote-desktop surfaces, heavily virtualized lists and cross-origin iframe content. With no element reference available, the model works from `screenshot` and `zoom` and clicks by coordinate.

**Step 1: resize.** Suppose the viewport is 2000 by 1200 pixels and the application picks a resize factor of 0.5, returning 1000 by 600 images. Sizing is the application's job, since the API rejects oversized toolset images instead of downscaling them. The chosen size has to fit the model's image size limits and, once a request carries more than 20 images, a stricter per-image limit.

**Step 2: hold the size steady.** No display dimensions are declared for this toolset. The model infers the viewport from the screenshots, so every one of them is returned at 1000 by 600.

**Step 3: zoom.** The model zooms in on the shape. Its `region` is given in the pixel space of the full screenshot, and later coordinates stay in that space too.

**Step 4: scale the click up.** The model sends `left_click` with the target `{"type": "coordinate", "x": 300, "y": 220}`, measured from the top left of the rendered page with no window frame or desktop counted. This Python helper applies the inverse factor:

```python
FACTOR = 0.5


def to_browser_pixels(target):
    return round(target["x"] / FACTOR), round(target["y"] / FACTOR)
```

The real click goes to (600, 440). If the canvas sits inside a frame, the executor determines which frame that point lands in.